Mid-market respondents were the least likely to call themselves very optimistic about the role of AI agents at their organization in 2026, at 38%, compared with 64% at enterprises and 78% at startups and small and mid-sized businesses (SMBs). The "somewhat optimistic" answer ran the other way: 53% of mid-market, 36% of enterprises and 22% of startups and SMBs. These percentages apply to director-level-and-above decision makers using only off-the-shelf AI agents, as reported in the 2026 State of AI Agents Report, a claude.com guide.